**Apart from activity IDs, what state does a Security posture integration have to persist between runs?**

Persist the start time of each daily re-read that completes. The daily re-read is the once-a-day pass over the Compliance API Activity Feed with a 15-day look-back window, and its latest recorded start tells you how to recover from a gap. If more than a day has passed since that start, set `created_at.gte` for the next daily re-read to 15 days before the recorded start, not 15 days before now. With a latest start of `2026-11-02T03:00:00Z` and several missed days since, the value is `2026-10-18T03:00:00Z`. The same timestamp governs cleanup: delete a stored `id` only if it was stored more than 16 days before that start.